**Q: I keep seeing dated tool names for the text editor, code execution and web fetch. Which Anthropic Python SDK version first supported each one?**

The Anthropic Python SDK added these four tools between June and September 2025:

| Tool | SDK version | Release date |
|---|---|---|
| `text_editor_20250429` | 0.53.0 | 2025-06-09 |
| `text_editor_20250728` | 0.61.0 | 2025-08-05 |
| `code-execution-2025-08-26` | 0.65.0 | 2025-09-02 |
| `web_fetch_20250910` | 0.67.0 | 2025-09-10 |

The date inside a tool's name is not always the date the SDK added it. For example, `text_editor_20250429` reached the Python SDK on 2025-06-09. Of these four, only `web_fetch_20250910` arrived on the date in its name. Version 0.67.0 is the first release that supports all four tools.